**Org-chart tool: fine for normal calls, refused for scripted ones**

*Asked by a backend engineer:* Our tool takes an employee whose reports are also employees, so the schema references itself. Regular tool use accepts it. Surely letting Claude call it from code uses the same validation?

*Answer:* It doesn't. On the Claude API, programmatic tool calling (Claude invoking your tools from code in the code execution container, tool version `code_execution_20260120` or later) can't be enabled for a custom tool whose `input_schema` contains a recursive `$ref`, meaning a reference cycle. As soon as that tool's `allowed_callers` lists a code execution tool version, the request fails with a `400 invalid_request_error`, and the message contains `Circular $ref detected`. Direct tool calling accepts that identical schema, which is why you never saw a problem before.